AI Fluency for Scientists (beta) is a Claude Academy course in which learners build three things. One is a workspace where Claude already knows their research, so they can stop explaining it. Another is an agent that finds the new papers in their field and reports to them every week. The last is a five-task benchmark that shows whether a new model is better at their work.